**`listen.public_url` in Claude apps gateway**

`listen.public_url` is the `gateway.yaml` key for the public origin of Claude apps gateway, and it determines the `redirect_uri` that your identity provider (IdP) receives. Behind an ALB (Application Load Balancer), set it to the external `https://` origin and register `<public_url>/oauth/callback` with the IdP. If the key still names the local or inner `http://` origin, the IdP gets the wrong `redirect_uri`, and a login that worked locally fails behind the ALB.